**Every new model ships with published scores. Why would a scientist need a personal benchmark on top of those?**

Public scores say little about your own work, and new models come out often. For those two reasons, the Claude Academy course AI Fluency for Scientists (beta) recommends building your own benchmark: a repeatable way to measure whether AI is getting better at the tasks you care about. The one you build in the course has five tasks. With it in hand, you can tell in minutes whether a newly released model is better at your work. The course also has you decide in advance what you will do when a model does improve.